A used-car marketplace has Claude look up market news and read the linked pages. Its developer moved to the newest tool versions and wants to know whether data handling changed.

It did. In the Claude Messages API, `web_search_20260209` and later and `web_fetch_20260209` and later use dynamic filtering by default. Dynamic filtering relies on code execution. It is eligible for neither form of zero data retention (Legacy ZDR or the beta Enterprise Frontier Safeguards arrangement, EFS ZDR) nor for HIPAA readiness, so these versions start outside ZDR. The API can't be relied on to block them.

To turn dynamic filtering off, set this field on each tool:

```json
"allowed_callers": ["direct"]
```

Web search is then eligible for ZDR and HIPAA readiness. Web fetch becomes eligible for ZDR only.